**Declined by every model, or never tried on the second one?**

Two situations look alike on the Claude API: fallback ran and all models refused, or the fallback model never got to run. The second happens, among other cases, when the fallback model is overloaded or rate limited, and the caller receives a refusal although fallback is set up. For those two conditions the response offers a clue, a model named in `stop_details.recommended_model`. A manual retry on another model is an option if the refusal category allows it.